**The Connectors tab in Claude Desktop**

The **Connectors** tab is where you manage or disconnect connectors in Claude Desktop. Connectors are MCP servers with a graphical setup flow that let Claude interact with your tools. To open the tab, click **Customize** or **Plugins** in the sidebar. If you don't see a **Connectors** tab there, your connectors are in the **Your plugins** section.